**`memory_store_id` in the deletion response**

`memory_store_id` is a string field of `BetaManagedAgentsDeletedMemoryStore`, the object returned by the Claude API's beta endpoint `DELETE /v1/memory_stores/{memory_store_id}`. It holds the ID of the memory store that was deleted, an identifier of the form `memstore_...`. The store behind that ID is no longer retrievable, and neither are any of its memories or versions.